The head of a small biotech team has been asked to approve a new data resource for his chemists to use with Claude. Before agreeing, he has two questions: what does the resource hold, and how was it put together?

The resource is the ChEMBL Database, which Claude can access through the ChEMBL Connector. Its listing in the Claude marketplace describes it as "a manually curated resource of bioactive drug-like compounds with quantitative binding and functional data against biological targets."

That description answers both questions. As to contents, ChEMBL covers bioactive drug-like compounds, and for those compounds it holds two kinds of quantitative data, binding data and functional data, each against biological targets. As to how it was assembled, the database is manually curated. If he approves, his team can use the "Add to Claude" link on the marketplace listing named "ChEMBL".